**Briefing: Claude Sonnet 4 and Claude Opus 4 retired from the Claude API (June 15, 2026)**

On June 15, 2026, Anthropic announced in its claude.com changelog that two models, Claude Sonnet 4 and Claude Opus 4, were now retired. The entry, titled "Claude Sonnet 4 and Claude Opus 4 are now retired," carried the label Deprecated and was tagged for the Engineering department and for API accounts.

*What changed.* All requests to either model on the Claude API return an error. Retirement, in this announcement, means that the Claude API no longer answers requests addressed to these two models.

*Which identifiers are affected.* A model ID is the string an application uses to name the model it is calling. Two IDs were retired:

```
claude-sonnet-4-20250514
claude-opus-4-20250514
```

The first ID belongs to Claude Sonnet 4 and the second to Claude Opus 4.

*Who has to act.* Anthropic wrote that "any application still calling them needs a different model ID." A service that still names one of the two IDs above in its Claude API requests receives errors until the ID is changed.

*What to use instead.* In the same June 15, 2026 announcement, Anthropic recommended two models as replacements: Claude Sonnet 4.6 and Claude Opus 4.8.